**`oid` and `tid` claims in an AKS federation rule**

`oid` and `tid` are the two claims that an Anthropic federation rule matches for an Azure Kubernetes Service (AKS) pod using Entra Workload Identity. `oid` carries the managed identity's object ID and `tid` carries the Microsoft Entra tenant ID. Tokens that match are exchanged for Claude API access as the target service account.

```json
{
  "name": "azure-inference-worker",
  "issuer_id": "fdis_...",
  "match": {
    "audience": "<APP_ID>",
    "claims": {
      "oid": "9f8e7d6c-1a2b-3c4d-5e6f-...",
      "tid": "<TENANT_ID>"
    }
  },
  "target": {
    "type": "service_account",
    "service_account_id": "svac_..."
  },
  "workspace_id": "wrkspc_...",
  "oauth_scope": "workspace:developer",
  "token_lifetime_seconds": 600
}
```